What prompted an investigation and how it was carried out are recorded in two parts of the memo. One part gives the initiating event, numbered allegations taken from the logged issues, explicit exclusions with reasons, and two date ranges, one for the alleged conduct and one for the investigation. The other has an interview table (Witness, Role, Date, Notes), document categories with volume and dates, further sources like policies or HR records, and limitations, including sources requested and never obtained. These are Background and Scope and Methodology in the internal-investigation skill's memo template, from the employment-legal plugin in Anthropic's claude-for-legal repository.